**An AGENTS.md added as a `project` file**

The agents-md plugin in Claude Code adds `AGENTS.md` with the kind `project`, which makes it a project instruction file to everything downstream. It gets the same place in the context, the same framing, the same omission rules and the same announcement as any other. The omission rule matters for agents that omit project instructions, which are Explore, Plan and a custom agent with `omitClaudeMd`: for these the engine keeps only `managed` instruction files.